Who decides when AI helps draft classroom material? The teacher does. AI speeds the work up, while the teacher's expertise stays necessary and the decisions remain with the teacher. A 7th grade science teacher, for instance, can have AI draft a text and then apply her content knowledge to evaluate and revise it. This principle, that AI accelerates but doesn't replace expertise, comes from Claude Academy's "AI Fluency for K-12 Educators" course.